**AWS Agents for DevSecOps: what's it for?**

The AWS Agents for DevSecOps plugin for Claude Code covers four kinds of work. First, it investigates incidents. Second, it helps with release readiness by reviewing code and executing UAT (user acceptance testing). Third, it scans code for vulnerabilities. Fourth, it runs penetration tests. Two agents do this work: AWS Ops Agent and AWS Security Agent. The incident and release tasks fall to AWS Ops Agent, and the vulnerability scanning and penetration testing fall to AWS Security Agent.